A podcast company turns transcripts into long articles with Claude. Its cost dashboard logs one entry per article, taken from the last API response, and the totals come in below the invoice. Many articles pause, get continued over several calls, and now and then involve a retry.

The gap comes from how Resumable Messages is billed. With this beta feature of the Claude API (beta header `resumption-2026-10-08`), one turn can span a first request and later resuming requests. The API bills each request of the turn that it serves, and retries are included.

An article that took an opening request, two resuming requests and one served retry is billed as four requests, at the rates of the model used. The dashboard should record `usage` for every request of the turn and sum those values per article, instead of keeping only the last response.